**Decision guide: tools and image resolution for computer use on Claude Opus 4.8**

Computer use is the capability that lets Claude operate a computer, working from images that your application sends. Setting it up on Claude Opus 4.8 involves two decisions.

**Which tool?**

| Need | Identifier supported by Claude Opus 4.8 |
|---|---|
| Computer use, as a toolset | `computer_toolset_20260801` |
| Computer use, as a tool version | `computer_20251124` |
| Tasks inside webpages (browser use tool) | `browser_toolset_20260801` |

Both computer use identifiers work with this model. When the task takes place inside webpages, the browser use tool is the option meant for it.

**Which resolution?**

Computer use on Claude Opus 4.8 works across a range of resolutions, with a ceiling of 2576px / 3.75MP. Within that range, the choice depends on how much cost matters.

- For a good balance of performance and cost, send images at 1080p. Anthropic's internal computer use testing supports this setting.
- For a particularly cost-sensitive workload, use 720p or 1366×768. Both cost less and still perform strongly.
- Higher resolutions are available up to the 2576px / 3.75MP maximum.

These figures are starting points, and your own testing should determine the ideal settings for your use case. Resolution is also not the only control. The effort parameter, which trades intelligence against token spend across the levels `low`, `medium`, `high`, `xhigh` and `max`, is worth experimenting with, because it can help tune how Claude Opus 4.8 behaves during computer use.